**Settings > Privacy > Import** in Claude Desktop depends on two things after a migration from a cloud provider to Claude Enterprise. One is the `importThirdPartyHistoryIntoOrgUUID` key, which should stay deployed in the policy or profile. The other is the data of Claude (third-party), the name for the app on the cloud provider, which should stay on the computer. Migration runs in one direction: work done in Claude Enterprise remains in Claude Enterprise and doesn't show up in Claude (third-party).